An engineering manager who prefers the keyboard wants to tuck away the progress display, see the data behind it, and record approval of the plan without reaching for the mouse. The Code Modernization plugin's early-access live progress pane in Claude Code has commands for all three:

```
/modernize-panel [open|close|json]
/modernize-sign [name, role]
```

`/modernize-panel` shows or hides the pane and works the same switch as the **hide** and **show pane** buttons. Its `json` argument prints the reading that the pane draws from. `/modernize-sign` signs the brief's approval block, which records who approved, when, and whether the approval covers Phase 1 or the full plan. It changes nothing else in the file, and the **sign the brief** button fills in the same block.